# Worked example: an empty MCP tool list in a Python Agent SDK session

A project defines one MCP (Model Context Protocol) server in `.mcp.json`, passes none in code, and lists none of its tools in `allowed_tools` or a permission rule. Tool search, the feature for large tool sets, is on. This Claude Agent SDK script prints the MCP tools in the init message:

```python
import asyncio
from claude_agent_sdk import query, ClaudeAgentOptions, SystemMessage


async def main():
    options = ClaudeAgentOptions()
    async for message in query(prompt="...", options=options):
        if isinstance(message, SystemMessage) and message.subtype == "init":
            mcp_tools = [t for t in message.data.get("tools", []) if t.startswith("mcp__")]
            print("Available MCP tools:", mcp_tools)


asyncio.run(main())
```

TypeScript uses `message.type === "system" && message.subtype === "init"` with `message.tools.filter((name) => name.startsWith("mcp__"))`.

The list can come back empty. Claude Code sends the init message after the first-turn wait for servers passed in `options.mcpServers`, and `tools` covers only connected servers plus those with a cached tool list. Statuses in the message are a snapshot from the time of sending, so this server can show `pending` and connect later.

One fix targets the single server:

```json
{
  "mcpServers": {
    "filesystem": {
      "command": "npx",
      "args": ["-y", "@modelcontextprotocol/server-filesystem", "/Users/me/projects"],
      "alwaysLoad": true
    }
  }
}
```

Startup now waits for this server's tools, for 5 seconds at most by default. The first turn receives them at full schema, and tool search does not defer them. A remote server with a cached tool list would supply its tools with no connection and no startup delay.

The broader fix sets `MCP_CONNECTION_NONBLOCKING` to `0`, which holds the init message for the entire connection batch. Both fixes share one cap, which `MCP_CONNECT_TIMEOUT_MS` changes in milliseconds, and servers still pending at the cap keep connecting in the background.